`GIT_CONFIG_COUNT`, `GIT_CONFIG_KEY_n` and `GIT_CONFIG_VALUE_n` carry git settings that a Claude Code self-hosted runner places in the environment of the `checkout` and `post-session` hooks before they run, alongside git environment variables. This requires Claude Code v2.1.280 or later. Git ranks these values above every configuration file. The runner sets them because the hooks hold the session's access token and their git reads files that sessions can write, such as `~/.gitconfig` and a checkout's `.git/config`. The session's own git isn't affected. Self-hosted environments are in public beta on Team and Enterprise plans.